A `response_requested` Safety Notice in Enterprise Frontier Safeguards (beta) is Anthropic's request that your team respond. It can report that no valid response was found for the Safety Case (investigation request) in `case_ids` and ask for the response file before `respond_by`. In one example notice, the text also allows for a very recent upload:

```json
"message": "Anthropic has found no valid response to the Case in case_ids. Review the Case and write your response file before the time in respond_by. If you wrote a valid response file in the last hour, ignore this notice."
```